**A Conversation Before the First Commit: Who Writes the Loop?**

Two engineers are starting an inventory assistant that calls their own functions through the Claude Messages API.

**Priya:** I sketched a `while` loop that calls the API, looks for tool requests and sends results back.

**Tomás:** The SDK already has that. The tool runner calls the API, detects the tool use requests, executes our functions, feeds the results to Claude and repeats until Claude stops calling tools. It's in beta, and it is the recommended default for a custom-tool agent.

**Priya:** In every language?

**Tomás:** In seven SDKs: Python, TypeScript, Java, Go, Ruby, PHP and C#. Our service is Java, so we're covered. The warehouse team writes Rust, and they have to use the manual loop.

**Priya:** So when would my sketch be the right call?

**Tomás:** Three needs point to a manual loop: a person approving calls, custom logging, or conditional execution of tools. Do we have any of those?

**Priya:** Not for stock lookups. What about the supplier quote tool? It's slow, and I wanted to answer the call right away with `status: "running"`.

**Tomás:** That is an async tool, and it's a further exception. The tool runner doesn't support async tools, so an agent that uses one needs a loop that we write ourselves.

**Priya:** Then the lookup assistant goes on the runner, and the quoting agent keeps my hand-written loop.

**Tomás:** Agreed. If purchasing later wants a manager to approve reorders, we move that flow to a manual loop too.